**Reference card: parallel tool use by API, platform and tool**

Parallel tool use lets Claude return more than one `tool_use` block (a request to run a tool) in a response. Its status depends on the API and the platform, and the rules for executing the calls depend on the tool.

*By API.* The Messages API enables it by default. Switching it off takes `disable_parallel_tool_use: true` inside the `tool_choice` object, not at the top level of the request. In Python:

```python
tool_choice={"type": "auto", "disable_parallel_tool_use": True},
```

With type `auto`, this setting limits Claude to at most one tool call per response. Managed Agents differs: parallel tool use is always on there.

*By platform.*

| Platform | API and status | Models |
| --- | --- | --- |
| Claude API | Messages API available; Managed Agents beta | All |
| Claude Platform on AWS | Messages API available; Managed Agents beta | All |
| Claude Models on Google Cloud (Anthropic managed) | Messages API available; Managed Agents beta | All |
| Amazon Bedrock | Messages API available | All |
| Amazon Bedrock (bedrock-runtime) | Messages API available | All |
| Claude Models on Google Cloud (Google managed) | Messages API available | All |
| Microsoft Foundry | Messages API available | All |

*By tool.* For your own tools, execution order is up to you. The computer use tool and the browser use tool leave no choice: when several of their member tool calls arrive in one turn, execute them one after another in the order given and halt at the first failure. Every call that you skip still receives a `tool_result` with `is_error: true`, and each of the two tools defines the exact text for those skipped calls.